A graduate student's habit tracker, built by Claude, does everything she asked. Still, it feels like a demo: nothing moves, nothing greets her, and she rarely opens it.

Motion and small personal touches are what separate a prototype from an app someone wants to use, and she can ask Claude for them in a follow-up prompt. Intro animations, hover effects and a first-time setup screen are all fair requests. One version: "Add a first-time setup that asks my name and birthday. Use my name in the header and calculate my age somewhere subtle." She can describe animation just as specifically, for example asking that a completed card explode into hundreds of tiny, dissolving particles that keep the card's colors.